"Track spend by cost code with project tags" is the Claude support article that explains who has access to project tags, how to set them up, and which products record a project. A project tag is a label on a claude.ai project, and access to tags is required before reporting on them through the Usage and Cost Analytics API (beta, Claude Enterprise organizations only). Developers who use an SDK or the `ant` CLI also need its latest version.